**`Reading a local file from outside this session's connected folders` in Cowork**

This Artifact tool result comes from a Cowork session running on your machine in the Claude Desktop app. Claude Code couldn't confirm the file is a regular file inside the connected folders, and the session can't show an approval card, as when it's set to skip all approvals. Claude Code refuses to read the file:

```text
Reading a local file from outside this session's connected folders, or through a link, needs the approval card, and no one can answer it in this Cowork session.
```

If the file couldn't be examined at all, the message names that failure instead, such as `cannot read file_path (ENOENT)`.